Duplicate charges for server tool use are a risk whenever a refused Claude Messages API request is resent to another model with no token attached: the tools can execute again and be billed again. This can happen even in carefully written code, because certain refusals simply don't supply a token in `stop_details`. Before retrying, check whether the refusal included one. The value to look for is `fallback_credit_token`, part of the fallback credit beta (`fallback-credit-2026-07-01`).